A web app adding Zoom meetings has to decide between showing a full-page meeting and embedding the meeting UI within its own page. The full-page route, which keeps the familiar Zoom interface, is called Client View. The embeddable route, which comes with a Promise-based API, is called Component View. Both belong to the Zoom Meeting SDK for Web, according to the Zoom plugin's `zoom-meeting-sdk-web` skill in anthropics/knowledge-work-plugins.